# Case log: three tickets from a managed Claude Desktop for Windows fleet

**Ticket 1: "The parameter is incorrect"**
The message appears after a deployment through the mobile device management (MDM) tool. The usual explanation is double registration: Claude Desktop's in-app updater and the MDM both registered the package, so the Claude package family holds duplicate entries. Updates need one owner. This team wants to release versions on its own timetable, so it sets the `disableAutoUpdates` policy to 1 and ships new MSIX builds through the MDM from then on.

**Ticket 2: "Installation failed: AddPackage failed with HRESULT 0x80073CF6"**
Windows cannot register the new package because a previous Claude install or update left the old one partially registered. Before acting, the technician tells the user what the installer's automatic repair removes in this state: the previous package's local app data, which includes app settings, the saved sign-in, and files that exist only inside Cowork. Chat history and anything in the user's own folders remain. The technician restarts the device and runs the current installer elevated. If the error repeats, the next move is a Support request with `ClaudeSetup.log` from the user's Temp folder. IT must then recover the device in system context, following steps that Support provides.

**Ticket 3: Cowork virtualization error on a machine with VirtualBox**
Where VMware or VirtualBox shares the machine, the Windows hypervisor has to be set to launch at boot. The technician runs `bcdedit` in an elevated prompt and sees that `hypervisorlaunchtype` does not read Auto. One command followed by a restart corrects the setting:

```
bcdedit /set hypervisorlaunchtype auto
```